An attachment sent from a Claude Code session to the fakechat browser UI appears as `[filename]` beneath the message text. It gets there through the optional `files` parameter, documented as "absolute path, 50MB". A second optional parameter, `reply_to`, accepts a message ID, and the message body goes in `text`. All three parameters belong to `reply`, the fakechat plugin's tool for sending to the UI.